# FAQ: managing the Remote Control connection in Claude Code

Remote Control is the Claude Code feature that links a session on your machine to claude.ai/code and the Claude mobile app.

**Can I cut remote access without ending my work?**
Yes. In a connected interactive terminal session, run `/remote-control` again to open the status panel and disconnect there. The local session continues. The panel also displays the session URL and a QR code for connecting another device.

**How will I learn that the connection failed?**
In an interactive session the `/rc` indicator changes to show the failure. The reason arrives as a notification and is also written into the conversation.

**Should I always run `/remote-control` after a failure?**
Run it to reconnect unless the reason says the session changed elsewhere. "Another connection took over this session" means another device or Claude Code session now has it, so run the command only to take it back. After "This session was ended or archived from another device or app", run the command only if you want the session back; Claude Code reopens an archived one. "The server no longer reports this session" suggests that it may have been deleted from another device or app.

**What if the command opens a dialog instead?**
When the dialog reads `Remote Control isn't connected.`, carry out the step it gives. Examples are running `/login`, or selecting **Continue** and trying again.

**Does the connection serve only phones and browsers?**
No. With cross-session messaging, messages between your own sessions on different machines travel over the same connection.